`output_config.effort` can be set on a `role: "system"` message inside an InvokeModel request on Amazon Bedrock (`bedrock-runtime`), and doing so changes Claude's effort mid-conversation. The feature is named per-message effort and is in beta. Two conditions apply together. The request has to send the `mid-conversation-output-config-2026-07-01` beta, and the model has to be one that supports per-message effort on `bedrock-runtime`. Meeting only one condition is not enough.